**Is there any way to see which thinking or effort setting the fallback model ended up using? I left those off my entries.**

Mostly not. The response reveals only `usage.speed`, so work out the rest from the rules. Under the `server-side-fallback-2026-07-01` beta, four settings resolve the same way: `output_config.effort`, `output_config.task_budget`, `thinking`, and `speed`. A value on the `fallbacks` entry wins. Without one, the request's value is used when the fallback model supports it. Failing that, the model's own default applies, and no error is raised.

Since your entries set nothing, you got the second or third outcome. The leniency has a limit: an invalid value on a supported field still returns a 400 error. An entry with `speed: "fast"` for a model that lacks fast mode is one such case.